When the **Compliance API** toggle doesn't let an organization switch off Anthropic's Compliance API, the next step is to contact Anthropic. This can happen to a Claude Console organization with Enterprise Frontier Safeguards, which has no self-service way to disable it. The organization should direct its question to its Anthropic account team or to Anthropic support at support.claude.com.